**Q: Brendan MacLean: does he have a formal tie to Anthropic's programs? I thought he was some kind of ambassador.**

That's correct. Brendan MacLean is a Claude Developer Ambassador, and his lab, the MacCoss Lab at the University of Washington, is part of Anthropic's Claude for Open Source program. He is the principal developer of Skyline, open source protein analysis software in active development since 2008. Anthropic's article "Onboarding Claude Code like a new developer: Lessons from 17 years of development" identifies him in both roles and describes how he applied his method for onboarding new developers to Claude Code on Skyline's 700,000+ lines of C#.